**Reaching a local or intranet server from Claude Code**

To have Claude Code read a response from a server on your machine or an intranet host, tell Claude to run `curl` against it using the Bash tool. The usual web-page tool won't do this job for addresses like `localhost`, since any hostname lacking a dot gets rejected. The tool with that restriction is WebFetch.